Atlassian Forge Skills, a Claude marketplace plugin made up of Forge-focused skills and MCP configuration, supports building Teamwork Graph connectors. According to the plugin's listing, those connectors are for Rovo Search and Rovo Chat. Connector building sits alongside the other Atlassian Forge tasks in the bundle, such as scaffolding and deploying apps.